A verified research group can give its members free Claude Team seats for 12 months, counted from sign-up, by choosing Standard seats on the Claude Team plan for scientists. Members who need the Premium seat type are billed $15 each month, and a group that chooses annual billing pays $180 per Premium user for the year. Both the $0 Standard price and the Premium price are limited to that 12-month discount period.